A developer who already has a working set of Claude Opus 4.7 prompts can run them unchanged on Claude Opus 4.8 and expect good performance. The same model is a strong candidate when the workload involves agents that work over a long horizon, tasks that depend on memory, vision tasks, or knowledge work, since those four areas are where Claude Opus 4.8 is particularly strong.